Claude Managed Agents entered beta on April 8, 2026 as a fully managed agent harness, built for running Claude as an autonomous agent. Three things came with the harness at launch: secure sandboxing, built-in tools, and streaming over server-sent events. Because the product was in beta, all of its endpoints required the `managed-agents-2026-04-01` beta header.